The agent assist tool is one of three key Coinbase systems into which Claude was integrated, according to Anthropic's case study. It helps Coinbase's human support agents draft responses, explain procedures, and access relevant information. Varsha Mahadevan, Senior Engineering Manager at Coinbase, noted of it, "It's highly efficient to not spend time or effort refining responses in multiple languages for the customer."